No code changed in the bike-share maintenance triage app, which runs on Azure Kubernetes Service (AKS), yet its Claude calls now stop at a `401` with the message `Authentication failed`. Decoding the Microsoft Entra token and subtracting `iat` from `exp` gives three hours.

That token lives longer than Workload Identity Federation is configured to accept. The **Microsoft Entra** tile in the Claude Console's **Connect workload** wizard creates the federation issuer with `max_jwt_lifetime_seconds` at `7500`, enough for the default 60- to 90-minute `client_credentials` token on the Entra Workload Identity path. A tenant token-lifetime policy or Continuous Access Evaluation (CAE) can stretch the token beyond 7,500 seconds, and exchanges fail until the limit is raised to match.

Edit the issuer on the **Issuers** tab of the Workload identity page. Tenants that also run managed identity workloads should use `86400`. A higher limit keeps a leaked Entra token exchangeable for longer.